**Q: Is a full data export in Claude Enterprise the same thing as the Compliance API?**

No, although the two are easy to confuse. A full data export is a separate capability that belongs to the Primary Owner. Its purpose is to pull your organization's data wholesale, as opposed to reviewing it case by case.

The Compliance API is the content-carrying record: it holds activity feed events, chat data, file content, and audit log events, and you route it to security tooling where someone reviews it. When the need is all of the organization's data at once, ask the Primary Owner for a full data export. When the need is ongoing review of what was said or shared, use the Compliance API.